A dated tool `type` may need its own beta header, and under the Claude API's `inline-tools-2026-09-15` beta that need outlasts the tool. When such a tool is defined in a `role: "system"` message through a `tool_addition` block, the definition remains in the conversation history even after a newer definition replaces it or a `tool_removal` withdraws it. The header required by that `type` therefore goes on every later request of the conversation.